**Three questions for sorting any Claude API call in sandbox code**

Use this procedure on each call made from a `limited` cloud sandbox in Claude Managed Agents (beta, header `managed-agents-2026-04-01`). The errors named here reach sandboxes in stages from December 14, 2026.

**First: does the call fail for every key?** One group of calls is rejected regardless of which organization owns the key. Creating or updating an agent, session, environment or deployment belongs here, with 400 for the session's organization and 400 or 403 for another. So does a Messages API request that redeems a fallback credit, with the same codes. Changing keys won't help, so the call has to move.

**Second: who owns the key?** Another group fails only when the owner is an organization other than the session's. Examples that return 403:
- Messages API, Message Batches API, Models API and similar requests.
- The remaining requests for agents, sessions, environments or deployments, even plain reads.
- Triggering a Claude Code routine. Here the routine's token plays the role of the key, and trusting the other organization doesn't lift the error.

**Third: is the call known to be unaffected?** With the session's organization's key, reading or archiving agents, sessions, environments and deployments is unaffected, and so is deleting sessions or environments.

A call may pass the first two questions without appearing under the third. The documented lists don't include every call that the API rejects, so such a call can still fail.